**Session trace URL (Claude Managed Agents)**

`https://platform.claude.com/workspaces/{workspace}/agents/sessions/{session_id}` opens the live trace of one Claude Managed Agents session in the Anthropic Console. Every session has such a page, and it shows tool calls and messages streaming in real time. Replace `{session_id}` with the session's ID and `{workspace}` with the workspace that the API key belongs to. The literal value `default` fits only an API key from the organization's Default workspace. Print the URL immediately after creating the session, as in this TypeScript line:

```ts
console.log(`https://platform.claude.com/workspaces/${workspace}/agents/sessions/${session.id}`);
```